The procurement lead at a retail chain gets a request from his engineers, who want to use Anthropic's models in an inventory tool. His company already buys cloud services from Microsoft and has a spending commitment there. He asks whether the purchase can run through that existing arrangement.

It can, through Microsoft Foundry. Claude models are generally available in Microsoft Foundry, and teams can access them through their existing Microsoft relationship. Three things are handled through Azure: billing, authentication, and commitment retirement. For the procurement lead, that means the charges are billed through Azure and the commitment is retired there as well, while his engineers authenticate through Azure. Anthropic's on-demand webinar listing for "Claude in Microsoft Foundry: Building agents for production" describes this arrangement, and the webinar itself covers how to deploy the models in Foundry.